**Choosing how to supply an image to Claude**

Where an image currently lives suggests how to hand it to Claude in a Messages API request. Bytes that your code already holds can be encoded and sent inline. A picture with a web address can be referenced by that address, and one that was uploaded through the Files API can be referenced as an upload. These three routes match the API's three image source types, which are named `base64`, `url`, and `file` respectively.